To let customers choose their cloud, the author of a PHP survey-analysis product writes a factory function that runs `new $className()` for whichever Claude client is configured. A single line like that doesn't match how all the platform clients are built.

The Anthropic PHP SDK uses two construction patterns. Three clients are created with `new` and named arguments; the second and third here are in beta:

```php
new Anthropic\Bedrock\MantleClient(awsRegion: $region);
new Anthropic\Aws\Client(workspaceId: $workspaceId);
new Anthropic\GoogleCloud\Client(workspaceId: $workspaceId);
```

The other three are created with static constructors, which are methods called on the class:

- `Anthropic\Vertex\Client`: `::fromEnvironment()`
- `Anthropic\Bedrock\Client`: `::fromEnvironment()` or `::withCredentials()`
- `Anthropic\Foundry\Client`: `::withCredentials()`

The factory therefore needs a branch for each platform, calling the form that the class uses.